Platform Help is one of the two tool sets in Medidata's MCP, which is listed as the Medidata plugin in the Claude marketplace. It lets users query Medidata's platform documentation and get answers about the company's products. The marketplace listing names three products as examples: Rave EDC, Data Connect, and Clinical Data Studio.